**On Amazon Bedrock, is there one procedure that covers both EFS and ZDR?**

They share a starting point but follow separate paths. For Enterprise Frontier Safeguards (EFS) or zero data retention (ZDR) with Claude on Amazon Bedrock, you start the link between your AWS account and Anthropic from AWS, not through the usual flow of entering an account ID in Anthropic's Verification Portal. The next step depends on what you want:

- **EFS:** follow "Enterprise Frontier Safeguards on Amazon Bedrock".
- **ZDR for your end customers:** follow "Set up ZDR for your end customers".
- **ZDR for your company's own use:** ask your Anthropic account team how to start.